Ingrid tracks token consumption for her startup's agents in a spreadsheet. She wants cached and uncached tokens in separate columns, plus a note of which requests ran at the faster speed, but that last value is missing from most records.

The Managed Agents beta of the Claude API reports these numbers in the `BetaManagedAgentsSpanModelUsage` object, found as `usage` on `span.outcome_evaluation_end` events and as `model_usage` on `span.model_request_end` events. It has four counts: `input_tokens`, `output_tokens`, `cache_creation_input_tokens` (tokens used to create prompt cache), and `cache_read_input_tokens` (tokens read from prompt cache).

The optional `speed` field, `standard` or `fast`, is the inference speed tier the request actually ran at, and it mirrors `usage.speed` on `/v1/messages`. It is present only when the fast-mode beta is active, so Ingrid's import should allow that column to be empty.